A recruiter sends interview invitations all day. She has two recurring questions: when is there an open time for a meeting, and has the candidate opened her message yet?

The Superhuman Mail plugin for Claude has tools for both. Its Claude marketplace listing includes two calendar tools and two read-status tools among its 24:

```
create_or_update_event
get_availability
get_read_statuses
get_read_status_feed
```

The first pair, `create_or_update_event` and `get_availability`, goes with the listing's statement that users can schedule events from Claude, in workflows that span Gmail, Outlook and Google Calendar. The second pair, `get_read_statuses` and `get_read_status_feed`, goes with checking Read Statuses, which concern who has opened an email. The listing's example request for that is "who hasn’t opened the exec dinner invite yet?", and she could ask the same about her interview invitations.